"The 1% problem", Federation's session at Code w/ Claude 2026, has a description that makes two claims about trade compliance. One concerns the stakes: it is a field "where one wrong answer costs millions". The other concerns competitive advantage: in trade compliance, the description says, "domain expertise creates a moat foundation models alone can't cross". The 2-person team that the session discusses built on Claude.